Ten seconds after lifting its monthly allowance from $150 to $400, a theater company reloads its program-notes writer, sees another refusal, and reports that the change didn't work. Opening night is tomorrow.

The company pays for the app through Linked billing, a beta feature of Claude Platform OAuth, and the allowance is the app's spend cap. Raising or removing the cap does end the refusals that the cap causes, but a change takes about a minute to apply. The developer can ask the company to wait briefly and try again.

An Admin or Billing member makes the change on the Linked platforms page of the Claude Console: click the app, then **Edit spend cap**, with **Remove cap** available from there. Had the company left the cap alone, refusals with `linked_organization_spend_limit_reached` would last until 00:00 UTC on the first day of the next month.